How do database rows get from your application into code that Claude is running in the code execution container? You encode them, for example as a JSON string, and send them in a `user` message that references the `id` of the pending `tool_use` block, here `toolu_01`. No text blocks may accompany the result while programmatic calls are pending.

```json
{
  "role": "user",
  "content": [
    {
      "type": "tool_result",
      "tool_use_id": "toolu_01",
      "content": "[{\"customer_id\": \"C2\", \"revenue\": 38000}]"
    }
  ]
}
```

The carrier is the `tool_result` block, which the Claude API hands to the paused code in programmatic tool calling with `code_execution_20260120` or later.